**My pilot rows for a Claude eval show cache writes and cache reads in `usage`. Do I bill those at the normal input price?**

No, each has its own rate, and neither may be skipped. The rule for an eval cost estimate is that every `usage` field gets a price. Base input and output tokens are charged at the model's listed rate. Cache writes cost 1.25× the input rate, so at $A per million input tokens, written tokens cost 1.25 × $A per million. Cache reads are priced differently from model to model, so look up the read rate for the model your eval runs. First-party Claude pricing applies to first-party use; for Bedrock, Vertex or another provider, work from that provider's rate card.